anthropic-partners.skilljar.com is the partner training site that companies in Anthropic's partner program should keep using. It is unaffected by the early December closure of anthropic.skilljar.com, Anthropic's old course site. A company email domain that was allowlisted for partner access on Skilljar does not get that access enabled automatically on Claude Academy.